**Summaries read like a law review article**

*Claude's summaries of our leases are accurate, but property managers find them dense. Do I need a different model to get plainer output?*

Start by editing the prompt, because summary style is steered there. With the Claude API, the same model, such as Claude Opus 5.6, can be guided along three dimensions by changing your instructions. You can ask for a terser or a more verbose summary, for more or less technical terminology, and for a high-level overview or a lower-level treatment of the document. For property managers, an instruction along the lines of "keep it short, use everyday language and stay at the overview level" addresses all three. For a reviewer who wants depth, reverse each of those instructions.